Fatima is the office manager of a small design studio with no lawyer on staff. A former client is threatening suit, and she has a draft notice telling the team to keep their files. She wants to know whether she can just send it.

The `legal-hold` skill in the `litigation-legal` plugin of Anthropic's anthropics/claude-for-legal repository puts a check here. It tells Claude to read `## Who's using this` in the plugin's `CLAUDE.md`. If the Role is Non-lawyer, Claude is to ask whether an attorney has reviewed the legal hold and not to send the notice without an explicit yes. The skill's reason is that the scope, custodian list and timing create the preservation record the company will be judged on if spoliation (loss or destruction of evidence) is argued later.

Fatima can still draft and scope freely. Those steps do not require the gate; issuance does.